An issue filed in anthropics/claude-cookbooks can be closed with no reply if it is spam, strays off-topic or violates community standards. Alongside that possibility, every contributor is expected to behave respectfully and constructively. Both points make up the Code of Conduct in the Issue & Contribution Guidelines of the Claude Cookbooks repository on GitHub.